Shop, a shopping plugin on the Claude marketplace, lists four tools for checkout and three for carts. The checkout tools are `create_checkout`, `get_checkout`, `update_checkout` and `complete_checkout`. For carts, the plugin provides `create_cart`, `get_cart` and `update_cart`. Both groups have create, get and update tools, and only the checkout group has a complete tool.